Cards that must be an exact size for cutting, or a poster with very large type, are valuable because of their form. The `k12-lesson-plan-creation` skill from anthropics/k12-teacher-skills has such items made as extra artboards on the canvas, or, when producing Word documents, as separate files in the format that suits them best, such as a print-ready PDF. Any content they share with other pages comes from the `shared` registry to prevent drift, and the file is listed in the lesson's Materials. Pages that teachers and students read or write on stay in the `lesson.json` pipeline.